Lucía coordinates a theatre's seating planner, where name cards are pulled from a list and dropped on seats. The developer helping her asks whether a drag is expressed as one step or as a separate press and release.

The computer toolset of the Claude beta Messages API offers both forms. `left_click_drag` (input `BetaComputerLeftClickDragInput`) clicks and drags the cursor from `start_coordinate` to `coordinate`, so a card's position and its seat are described in a single action.

The press and the release also exist separately. `left_mouse_down` (input `BetaComputerLeftMouseDownInput`) presses and holds the left mouse button at the current cursor position. `left_mouse_up` (input `BetaComputerLeftMouseUpInput`) releases the left mouse button. Because `left_mouse_down` acts wherever the cursor is, the cursor's location at that moment determines what gets pressed.